A ferry operator's developer lets Claude Opus 5.5 adjust sailing times in an old desktop scheduling program. When a keystroke fails, her code writes a line to a log file and sends Claude an ordinary-looking reply, so nothing in the conversation marks the step as broken.

Her integration uses the computer use tool, the `computer_toolset_20260801` client toolset on the Claude API, where Claude requests actions and her application runs them. A failure is reported in the `tool_result` block that answers the call: set `is_error` to `true` and put a brief description of the problem in `content`. The `"toolset_name": "computer"` field stays, exactly as on a successful member result.

```json
{
  "type": "tool_result",
  "tool_use_id": "toolu_01Sb4g7TkY9wLu3pX6zM8eQc",
  "toolset_name": "computer",
  "content": "Error: Key press could not be sent to the window.",
  "is_error": true
}
```

If the action was one of several in the same turn, the remaining ones are answered without being run.